A developer's simulation works, but it calls a model once for every simulated person, and the bill keeps climbing. The Sim Francisco team hit the same problem at Anthropic's Claude Opus 4.8 Build Day hackathon in June 2026. Their first version made a separate inference call for each of 10,000 synthetic San Francisco residents, which got costly. Tejas Prabhune described the fix: "Over time, Claude ran an evolutionary clustering algorithm it created itself." That algorithm batched residents into about 300 representative personas. The grouped version held the same accuracy against Kalshi, Polymarket and historical results while cutting inference cost by 10 to 100 times. The team's advice to other builders was not to settle for the first approach that works, especially when it is expensive.